**Skills and plugins** is a tab on the Claude Tag admin page, `claude.ai/admin-settings/claude-tag`, and it holds the skills and plugins that Claude uses anywhere in Slack. Claude Tag is Claude working in a team's Slack channels, offered on Team and Enterprise plans. The tab belongs to **Claude's access**, the part of the page that holds what Claude can reach, alongside **Bundles**, **Claude's connectors**, **Personal connectors**, and **Channels**.